The `<use_animations>` block of `FRONTEND_AESTHETICS_GUIDE.md`, a Claude prompt guide in Anthropic's archived `riv2025-long-horizon-coding-agent-demo` repository, closes with guidance on priorities and implementation. Claude should focus on high-impact animations that enhance the visual experience. On technique, the block says: "Favor CSS-only solutions where possible, and when JavaScript is needed, keep it concise and modern." JavaScript is thus allowed when needed, while CSS is the first choice.